A developer gives Claude a stock-lookup function through the Anthropic Ruby SDK's tool runner, one of the gem's hand-written helpers. One day the function raises an exception, and the rescue clause he wrote for SDK errors never fires. He wonders where the failure went.

It went to the model. An exception from a tool inside the tool runner isn't treated as an SDK failure. It becomes a `tool_result` marked `is_error: true` for the model. This case is deliberately outside the `Anthropic::Errors::Error` family, the base class for everything the SDK raises on its own behalf, so `rescue Anthropic::Errors::Error` is the wrong place to look for it. The place to look is the `tool_result` with `is_error: true`.